**Fully locking down model-written JavaScript in an MCP host**

A Model Context Protocol (MCP) host that has the model write JavaScript for programmatic tool calling (code mode, where a sandboxed script makes the tool calls) may want fine-grained control over what that script can do, up to turning off all permissions. V8-based runtimes provide this. For a host on Rust, Node or the CLI, the example choices are Deno and `isolated-vm`. Neither is an endorsed option, and a developer should evaluate how mature each one is before adopting it.